**Normalized timesheet row in the payroll-prep skill**

The payroll-prep skill belongs to Anthropic's Small Business plugin, published in the GitHub repository anthropics/knowledge-work-plugins. During timesheet intake it tells Claude to normalize hours, meaning to put them into one fixed layout, with one row per person per day. The columns are:

```
person | date | in | out | break_min | regular | ot | pto | holiday | job
```

Each row therefore holds clock times, break minutes, the hour types and the job for a single day.